The August 2026 pairing on Anthropic's internal agentic-coding benchmark put Claude Opus 5 in the executor role, doing the task, with a pre-release snapshot of Claude Fable 5.1 as the advisor it consulted. The executor spent $1.26 USD less per attempt than Claude Opus 5 alone at its default effort. Consultations cost $2.47 USD, so the saving covered about half of the advice. At $6.21 USD per attempt, the pairing was the most accurate configuration measured at that time.